**Q: When one of my Claude Code hooks finds a failure, I figured I'd have to copy the error and paste it back to Claude myself. Is that how it works?**

There's no need to relay it by hand. A Claude Code hook that exits with code 2 feeds the failure straight back to Claude:

```
exit 2
```

Claude then reads the failure and fixes it without you asking. The exit code is the key detail when you wire checks as hooks. It applies to a stop hook that runs your tests and refuses to end the turn on a failure, and to a post-tool-use hook that lints and type checks after every edit. On an unsupervised run, this means that failures reach Claude even with nobody there to pass them along.